Bringing back automatic deletion of idle sessions' `/workspace` files on a Docker Compose deployment of self-hosted Claude Managed Agents takes one edit to the running release's `.env`, followed by `docker compose up --build -d` in that release's Compose directory while no session is running. Which edit depends on how the file looked before the rollback. A line that already existed gets its recorded value back, and a line that you added gets removed, since the default limit is 7 days. The line in question is `CMA_SANDBOX_WORKSPACE_KEEP`.